**`ANTHROPIC_IDENTITY_TOKEN_FILE` holds the path for federation only**

`ANTHROPIC_IDENTITY_TOKEN_FILE` is the environment variable that tells the Anthropic SDK and CLI which file contains the federation JWT for the Claude API. In Linked billing (Claude Platform OAuth, beta), the client assertion for `auth.claude.com` goes in the file named by `CLIENT_ASSERTION_FILE`. If the federation rule leaves its audience blank, the two audiences usually differ, so the operator obtains a separate JWT for each audience from its identity provider.